# How to send the isolation headers from Next.js on Vercel or from nginx

A Zoom Meeting SDK Web app needs SharedArrayBuffer, the JavaScript shared-memory API, for 720p (HD) video sending, 1080p video for webinar attendees, a gallery view of up to 25 videos, virtual backgrounds, background noise suppression and tab audio sharing on Chrome/Edge. That list comes from the Meeting SDK Web reference in the partner-built Zoom plugin in Anthropic's knowledge-work-plugins repository, which also supplies the configurations below.

**Step 1: Know the target.** The recommended method puts `Cross-Origin-Opener-Policy: same-origin` and `Cross-Origin-Embedder-Policy: require-corp` on all server responses. The reference describes it as the industry standard, working across all browsers, and warns that third-party iframes or content lacking CORS headers may break.

**Step 2a: On Vercel with Next.js,** return both headers from an `async headers()` function in `next.config.js`:

```javascript
module.exports = {
  async headers() {
    return [
      {
        source: '/(.*)',
        headers: [
          {
            key: 'Cross-Origin-Opener-Policy',
            value: 'same-origin',
          },
          {
            key: 'Cross-Origin-Embedder-Policy',
            value: 'require-corp',
          },
        ],
      },
    ];
  },
};
```

A Vercel project that does not use Next.js lists the same pair in the `headers` array of `vercel.json`, with `"source": "/(.*)"`.

**Step 2b: On nginx,** place two `add_header` directives, each ending in `always`, inside the `location /` block:

```nginx
server {
    location / {
        add_header Cross-Origin-Opener-Policy "same-origin" always;
        add_header Cross-Origin-Embedder-Policy "require-corp" always;
        # ... other config
    }
}
```

**Step 3: Review embedded content.** Check any third-party iframes and resources on the page, since those without CORS headers are the ones this method may break.